**Q: How recent is the knowledge in the current Claude models? I see two different "cutoff" terms and can't tell them apart.**

They measure different things. The reliable knowledge cutoff is the date through which a model's knowledge is most extensive and reliable. The training data cutoff refers to the broader range of data used in training.

For the latest lineup, the two dates happen to coincide on each model. Claude Opus 5.6 and Claude Sonnet 5.6 have Oct 2026 for both. Claude Fable 5.2 and Claude Haiku 5.5 have Jun 2026 for both. That means Opus 5.6 and Sonnet 5.6 have the more recent cutoffs, four months later than Fable 5.2, even though Fable 5.2 carries the highest price. Anthropic's Transparency Hub has details.